**How to request interface copy with /ux-copy**

The ux-copy skill belongs to the Design plugin in Anthropic's anthropics/knowledge-work-plugins repository on GitHub (file `design/skills/ux-copy/SKILL.md`). It writes new UX copy or reviews existing copy, including microcopy, error messages, empty states and calls to action (CTAs).

1. **Install the plugin.**

```bash
claude plugin marketplace add anthropics/knowledge-work-plugins
claude plugin install design@knowledge-work-plugins
```

2. **Start the skill.** Type `/ux-copy` followed by the context or the copy to review. Phrases such as "write copy for", "what should this button say?" and "review this error message" also trigger it, as do tasks like naming a CTA, wording a confirmation dialog, filling an empty state or writing onboarding text.

3. **Supply four inputs.** State the context (the screen, flow or feature), the user state (what the person is trying to do and how they feel), the tone (formal, friendly, playful or reassuring) and any constraints (character limits, platform guidelines).

4. **Follow the skill's three tips.** Be specific about context, because "Error message when payment fails" is better than "error message". Share the brand voice, with a line such as "We're professional but warm", so that Claude can match the tone. Consider the user's emotional state as well: error messages need empathy, while success messages can celebrate.

5. **Use connectors if they are available.** With a knowledge base connected, the skill tells Claude to pull the brand voice guidelines and content style guide and to check for existing copy patterns and terminology standards. With a design tool connected, it tells Claude to view the screen context in Figma to understand the full user flow, and to check character limits and layout constraints from the design.